To stay under what she believes is a 10-minute ceiling, a developer at a hiking guidebook publisher chops each chapter request into small pieces and stitches the streamed output back together in Go.

That ceiling doesn't apply to a stream's total length. The Anthropic Go SDK has two default 10-minute limits per attempt: a timeout on non-streaming Messages requests, and the default HTTP client's wait for response headers. Neither one stops a stream from `client.Messages.NewStreaming()` that keeps delivering data past 10 minutes.

Silence is what ends a stream by default: once started, it fails after 5 minutes without data. `option.WithStreamIdleTimeout()` on the client or request changes that, with `0` meaning no limit. If she wants a hard cap on the entire call, a context with a timeout provides it.